**Q: What can the token my iOS app gets from App Attest actually do, and how long does it last?**

It allows two operations on the Claude API: sending messages and counting tokens. Nothing else is permitted. Each access token is scoped to your workspace and expires after 1 hour.

App Attest is the method by which an iOS or macOS installation proves it is a genuine build of your registered app in exchange for such a token. The 1-hour lifetime doesn't create work for you, because the Claude for Foundation Models Swift package (in beta, requiring the OS 27 betas) requests fresh tokens as old ones expire. A feature that depends on any other API operation can't be served with this token.